**Offering screen or browser control partway through a conversation**

An agent on the Claude Messages API may need computer use or browser use only at a later turn. Sending the tool's full definition in a system message fails for these two tools: during the `inline-tools-2026-09-15` beta, the request gets a 400 error explaining that they can't be defined in a message. List the tool in the `tools` array from the first request instead. Then append a `role: "system"` message with a `tool_addition` block that points to it through a `tool_reference`. By-reference changes work under the same header, on models that support mid-conversation system messages.